**Using an environment variable to switch off `/ship` and `/steward`**

Skill overrides aren't the only way for an organization to disable Claude Code's two pull request commands, `/ship` and `/steward`. An administrator can do it with an environment variable instead, and one place to define it is the `env` key of managed settings. The value to assign is `1`, and the variable's name is `CLAUDE_CODE_DISABLE_SHIP`.